An aquarium's feeding-log summarizer keeps getting refused by the Claude API, so its developer has been adding print statements around the login code. The service signs in through Workload Identity Federation (WIF): it trades a JWT-SVID, the short-lived identity token issued by Idira Secure Workload Access (SWA), for an Anthropic access token.

The print statements aren't the place to start. The **Authentication events** tab in the Claude Console lists the workload's token exchanges. When a call returns a `401` `authentication_error`, the tab gives the reason, such as `jwt_issuer_mismatch`, `jwt_kid_not_in_jwks`, `match_subject_prefix` or `jwt_lifetime_too_long`, and each reason has its own fix. The tab also helps with inspecting the token: make a test call from the summarizer, then read the JWT-SVID's claims there.